Claude's computer use tool provides mouse and keyboard control of a desktop, and one recommended precaution is human confirmation at certain points. A person should approve decisions that might have meaningful real-world consequences. The same applies to any task that calls for affirmative consent, with accepting cookies, completing financial transactions, and agreeing to terms of service as examples.